**`claude_project_document_deleted` in the Compliance API**

`claude_project_document_deleted` (object `ClaudeProjectDocumentDeleted`) is an activity type returned by Claude's Compliance API activity feed, `GET /v1/compliance/activities`. It records that a document was deleted from a Claude project. Its `claude_project_id` field holds the tagged ID (a prefixed identifier such as "claude_proj_01HX...") of the project the document was deleted from. The record still lists a `filename` field, but that field is deprecated and no longer populated. After deletion, the document's name cannot be looked up.

```
GET /v1/compliance/activities?activity_types[]=claude_project_document_deleted
```